**Q: I'm adding a startup check that rejects models too old for programmatic tool calling. What's the floor for Opus, Sonnet, and Haiku, and does it move per cloud?**

Each family has its own floor, and it stays the same across platforms. The lowest listed versions for programmatic tool calling, the feature where Claude calls your tools from code in a code execution container, are Claude Opus 4.5, Claude Sonnet 4.6, and Claude Haiku 5.5. That holds for the Messages API on the Claude API, Claude Platform on AWS, Claude Models on Google Cloud (Anthropic managed), and Microsoft Foundry (hosted on Anthropic). Don't infer support from the tool version alone: Claude Haiku 4.5 accepts `code_execution_20260120` and later versions but doesn't support programmatic tool calling.